**"Network-shaped" path: does anyone need to step in?**

Tomás, a university research programmer, watches Claude try to save results through a `/net` automount path while his checkout sits on a local disk. Claude Code answers:

```text
This write was blocked because the path is network-shaped (a UNC share or /net automount spelling) while this session's checkout is local. Isolating cannot unblock it. If the file is genuinely inside the worktree /path/to/worktree, address it by its local, plainly-spelled path instead.
```

He wonders what he has to repair. Usually the answer is nothing, because Claude retries with the local spelling that the message asks for.

The message comes from Claude Code's worktree-isolation guard, which can't verify that a network path stays out of the shared (main) checkout. A blocked command reports the same cause for its working directory, and its message ends with `re-run the command from its local, plainly-spelled path`.